**Q: Twelve interns join on Monday and clicking through Claude Console a dozen times sounds dull. What does an invite need, and can I see when it lapses?**

An invite takes an `email` and an organization `role`, such as `developer`. The object that the Claude Admin API returns reports `status` and `expires_at`. In the Python SDK, repeat this call for each address:

```python
client = anthropic.Anthropic()

invite = client.organization.invites.create(email="intern@example.com", role="developer")

print(f"status: {invite.status}")
print(f"expires_at: {invite.expires_at}")
```

Mind the credential. Inviting a member is a sensitive action, and by default a Claude Console organization accepts only an access token with the `org:admin` scope for it, not an Admin API key. Put the token in `ANTHROPIC_AUTH_TOKEN` and unset `ANTHROPIC_API_KEY`, or the SDK sends the key.